**Fallback model chain: what fails without one on Amazon Bedrock**

A fallback model chain tells Claude Code which model to switch to when Amazon Bedrock rejects the session's model as unavailable. Without a chain, Claude Code can still switch on its own, but the request fails in cases that include these:

- The session is on a pinned model or an application inference profile ARN.
- The session remains on the specific Sonnet or Opus version it started on, such as with `--model`.
- In this session, `/model` was last set to a specific non-default Sonnet or Opus version, such as Opus 4.8.
- None of the models Claude Code tries is available.